**Q: We're rolling out Claude Desktop on a third-party deployment. Can I choose the hotkey that pops up Quick Entry for everybody?**

You can choose a default, but you can't force it on everyone. The managed-configuration key `quickEntryDefaultShortcut`, shown in the app as "Default Quick Entry shortcut," takes a string such as `Ctrl+Alt+K`. It has been available in Claude Desktop on third-party (3P) deployments since version 3.1623.0. Your value reaches only the users who haven't picked a shortcut of their own in Settings. If you leave the key unset, Claude Desktop falls back to its built-in shortcut for opening Quick Entry, which is a double tap of Option on macOS and `Ctrl+Alt+Space` on other platforms.